**`EnvironmentWorker` with both memory sync options set**

`EnvironmentWorker` accepts the sync interval and the delete-propagation option together. With the values below, a Claude Managed Agents (beta) self-hosted worker syncs memory stores every 10 s and logs would-be deletes without carrying them out. Note the units: seconds in Python, milliseconds in TypeScript, a duration in Go.

```python
EnvironmentWorker(client, environment_id=..., environment_key=..., workdir="/workspace", memory_sync_interval=10, memory_sync_deletions="log_only")
```

```typescript
new EnvironmentWorker({ client, environmentId, environmentKey, workdir: "/workspace", memorySyncIntervalMs: 10_000, memorySyncDeletions: "log_only" })
```

```go
// fields of environments.EnvironmentWorkerOptions
MemorySyncInterval: 10 * time.Second, MemorySyncDeletions: environments.MemorySyncDeletionsLogOnly
```